**Q: In staging I sent `billing_policy` to the Claude token counting endpoint and got a normal count back. Did it actually read the field?**

It took the field and then disregarded it. `billing_policy` belongs to Linked billing, the beta Claude Platform OAuth feature that lets your app choose, request by request, whether your organization or a customer's linked Claude organization pays. At `/v1/messages/count_tokens`, the field is accepted but ignored, on one condition: the request has to include the beta header `user-profiles-billing-2026-10-01`.

So a successful count isn't evidence that your billing setup works, because the endpoint does nothing with the value. The endpoints that can bill a customer are the Messages API (`/v1/messages`, except with billable code execution) and OpenAI SDK compatibility (`/v1/chat/completions`).